If a Claude API client in Python rejects an `httpx.Timeout` or `httpx.Client`, or fails at request time after receiving one, check which package the object came from. Version 1.0 and later of the `anthropic` SDK does not work with objects from the `httpx` package, and that covers transports and limits too. Code that imports the HTTP library directly should import `httpx2` under the familiar name.

```python
import anthropic
import httpx2 as httpx

client = anthropic.Anthropic(
    timeout=httpx.Timeout(60.0, read=5.0, write=10.0, connect=2.0),
)
```